**Q: We fully trust a sister organization, and our agent kicks off one of their Claude Code routines from its sandbox. It isn't using an API key, so is that exempt?**

It is not exempt. For Claude Managed Agents (beta), a request that triggers a Claude Code routine treats the routine's token as the key. If that token belongs to an organization other than the session's, the request fails with 403 from a `limited` cloud sandbox, even if you trust that organization. This error reaches sandboxes in stages from December 14, 2026, so move the trigger request out of the sandbox even while it still succeeds.